**Design note: a Python wrapper for Claude Enterprise groups**

Our internal tool wraps the group endpoints of the Admin API for Claude Enterprise (claude.ai). A group is a named set of organization members with optional attached roles. This note records the object shapes and call signatures that the wrapper relies on.

**Group record.** Creating a group returns `type: "rbac_group"`, an `id` prefixed `rbac_group_`, `name`, `source_type`, `role_ids`, `created_at` and `updated_at`. For a group freshly made through the API, `source_type` is `"direct"` and `role_ids` is `[]`, so our model must accept an empty role list.

**Member record.** `GET /v1/organizations/rbac_groups/{rbac_group_id}/members` needs the `read:rbac_groups` scope and orders results from oldest to newest. Every item has `type: "rbac_group_member"` plus `rbac_group_id`, `user_id`, `email` and `created_at`.

**Uniform signatures.** The Python SDK's membership methods differ in argument order. Both `members.list` and `members.add` lead with the group ID, and `add` receives the user through the `user_id` keyword. By contrast, `members.remove` leads with the user ID and receives the group through `rbac_group_id`. Our functions always take the group first and hide the difference:

```python
def list_members(client, group_id):
    return client.beta.organization.rbac_groups.members.list(group_id, limit=100)

def add_member(client, group_id, user_id):
    return client.beta.organization.rbac_groups.members.add(
        group_id, user_id=user_id
    )

def remove_member(client, group_id, user_id):
    return client.beta.organization.rbac_groups.members.remove(
        user_id, rbac_group_id=group_id
    )
```

The last two functions change membership, so they need an Enterprise Admin API key with `write:rbac_groups`.